The inbox skill is a Claude skill used by Anthropic's business development team that runs every hour. It scans a rep's inbox, finds every thread the rep needs to answer, and drafts a reply for the rep to read, edit, and send. John Albert's August 7, 2026 article describes it as the heaviest workflow built on the team's sales knowledge base, a document of common inbound questions and the team's best answers.